**Q: We already have a Claude Platform workspace. Can I switch where its data is stored at rest?**

No. On Claude Platform, the storage location is governed by a setting called workspace geo, which determines where data is stored at rest and where endpoint processing such as image transcoding and code execution occurs. You set it when you create the workspace, and it can't be changed afterward. At present there is also nothing to switch to, because `"us"` is the only workspace geo available.

Keep this setting apart from inference geo, which controls where the model itself runs. Inference geo is independent of workspace geo, and you can choose it per request with the `inference_geo` parameter on Claude 4.6 and later models.